Tool surface design for a Claude API agent, meaning the choice of which tools Claude is given, follows a recommended progression. Bash comes first, since it covers a broad range of actions. Dedicated tools, each defined for one action with typed arguments, are added afterward where a particular action needs to be gated, rendered, audited or parallelized.